Giving one team a plugin automatically while keeping it hidden from the rest of the organization is possible on Claude Enterprise plans. The organization-wide preferences in a plugin marketplace, such as "Installed by default" or "Not available," don't have to apply identically to all members, because Enterprise admins can override those plugin preferences for specific groups.